Authorization server metadata discovery is the stage of the Model Context Protocol (MCP) authorization flow, version 2026-07-28 for HTTP-based transports, that follows the client's choice of an authorization server. The MCP client sends a GET request to that server's metadata endpoint, trying the OAuth 2.0 and OpenID Connect discovery endpoints in priority order, and receives the authorization server metadata. The client registration step comes after it in the flow.